Six days a week, the process that serves a community orchestra's sheet-music librarian agent checks for jobs and finds none. The volunteer who maintains it wants the machine to wait for a nudge from Anthropic instead.

Claude Managed Agents (beta on the Claude API and Claude Platform on AWS) offers this as a webhook-triggered self-hosted worker. A worker is the process that claims queued work for agent sessions on the developer's own infrastructure. The event that wakes it is `session.status_run_started`.

The subscription is created in the webhook settings of the Claude Console, where the volunteer defines an endpoint that listens for `session.status_run_started`. That endpoint has to be reachable by Anthropic, which an always-on poller never requires. The handler behind it is written with the Python, TypeScript, or Go SDK, because the `ant` CLI worker can't be triggered by webhooks.